Claude for Word, the Claude add-in for Microsoft Word, keeps chat history locally in the browser using IndexedDB, a browser storage mechanism. The history is not synced across devices, and the user can clear it from Settings at any time. Neither reinstalling the add-in nor switching between Claude add-ins removes it. Clearing affects only the browser copy and leaves in place any messages or attached files that Anthropic keeps.